After a source install of the Claude Platform CLI, the executable sits in `$(go env GOPATH)/bin`, so that folder belongs on your `PATH`. Add it if it is missing. The install has a toolchain minimum as well: Go must be version 1.26.11 or newer. These two lines perform the `go install` of the latest `ant` CLI and then extend the path:

```bash
go install github.com/anthropics/anthropic-cli/v2/cmd/ant@latest
export PATH="$PATH:$(go env GOPATH)/bin"
```